**Q: I have a private project in Claude and about twenty teammates who need it. Is there a faster way than typing each name? And will they see my chats?**

Yes, there's a faster way, and no, they won't see your chats. For a classic project on a Team or Enterprise plan with project sharing enabled:

1. Click "Share" to the right of the project name.
2. Add people from your organization by name or email address. For your twenty teammates, copy a list of their email addresses and paste it into the Add people or groups field.
3. Choose a permission level, "Can view" or "Can edit."

Your teammates receive the project and its knowledge base. Your chats stay private unless you decide to share them.